**Why Claude Opus 5 queries need subagent caps most**

Claude Opus 5 hands work to subagents (separate agent instances for focused subtasks) more readily than earlier models do. In the Claude Agent SDK, that makes Opus 5 the model on which bounding delegation counts the most. Nesting depth is bounded with the environment variable `CLAUDE_CODE_MAX_SUBAGENT_SPAWN_DEPTH`, simultaneous subagents with `CLAUDE_CODE_MAX_CONCURRENT_SUBAGENTS`, and spend with the query option `maxBudgetUsd` (TypeScript) or `max_budget_usd` (Python). Before TypeScript SDK v0.3.219 and Python SDK v0.2.127, some limits are missing or default differently.

```typescript
const options = {
  allowedTools: ["Read", "Grep", "Glob", "Agent"],
  env: {
    ...process.env, // env replaces the subprocess environment in TypeScript
    CLAUDE_CODE_MAX_SUBAGENT_SPAWN_DEPTH: "1",
    CLAUDE_CODE_MAX_CONCURRENT_SUBAGENTS: "5",
  },
  maxBudgetUsd: 5,
};
```